Ravi corrected every problem that the automated review raised on his payments refactor and pushed the commit twenty minutes ago. The pull request is still held, and no fresh review seems to be starting.

This can happen with Claude Approvals: a failed Code Review from an earlier commit can keep holding the **Claude Approvals** check even after a fix is pushed. If no new review starts, Ravi can ask for one by posting a new comment on the pull request that contains only this text:

```
@claude review
```

Two details matter. It has to be a new comment with nothing else in it, so any note to his teammates belongs in a separate comment. The command also takes write access to the repository, so if Ravi lacks it, a colleague who has write access has to post it.